Riders of a bike-share network generate tables of trips, docks and repairs. The developer of its analytics chatbot on `claude-sonnet-4-6` includes the full database layout in every request so that column names come out right, even for questions that never touch the database.

That layout is lookup material, and Agent Skills have a content type for it. A Skill is a directory with a `SKILL.md` instruction file, and it may bundle resources: reference materials such as database schemas, API documentation, templates or examples. Resources are the type suited to factual lookup, and they load into context only when Claude reads them.

The developer saves the schema as a file in the Skill and references it from `SKILL.md`. Claude reads it with bash when a task needs it. In the Messages API, the Skill's `type` and `skill_id` go in `container.skills`, and the request includes the code execution tool.